**What the SDK tool runner takes off your hands**

The tool runner, offered in the Claude API's SDK, executes the tools Claude asks for and returns their results on your behalf. Its alternative is code you write: read each `tool_use` block in Claude's response, run the named tool, and send back `tool_result` blocks, errors included. That hand-written path is meant for applications that need custom control over how tools execute. Without such a need, the tool runner is the route to take.